Four kinds of data stay readable for a Claude Console organization that has Enterprise Frontier Safeguards and is linked under a Claude Enterprise parent whose Compliance API is off. Activity Feed events, Access Transparency events among them, come from `GET /v1/compliance/activities`. The transparency log is served under `/v1/compliance/transparency_log/`. Safety Cases and Safety Notices use the endpoints under `/v1/compliance/review/cases` and `/v1/compliance/review/notices`, and a flagged message is read with `GET /v1/compliance/review/items/{item_id}`. No other Compliance API endpoint works in this state, and these four groups require a credential restricted to the linked organization.